The demo chat that an aquarium-care app's founder shows to everyone looks worse after a patch, and he wants the patch pulled. The developer replayed forty saved conversations against Claude Opus 5.5, of which the demo is one.

The patch addresses preserved thinking, under which the Claude API invalidates `thinking` blocks that follow an edit to the `system` prompt, `tools` or earlier messages. Decisions about such fixes are made on the slice, the whole set of replayed conversations. One conversation's swing never justifies a revert, and an improvement in one conversation never justifies keeping a fix.

The developer first confirms with `prefix_diff.py` that the patch's own edit line is gone from the request pair where the break began. Once that pair is clean, she re-runs the replay probe on all forty and compares the share with a break and the first-break turn against the previous kept state.